A developer who already has a standard local stdio MCP server does not need format-specific tool logic to distribute it as a bundle. The host finds out what to start by reading `manifest.json`, spawns the command at `server.mcp_config.command` (such as `node`), and exchanges messages with it over stdio through pipes. Since only the packaging changes, Anthropic's build-mcpb skill, from the mcp-server-dev plugin, treats MCPB server code as the same thing as any local stdio server.